**Briefing: Warp and its self-improving agents (August 2026)**

**Subject.** Warp is an AI-powered terminal and agentic development environment that builds on the Claude Platform. Michael Segner profiled it on claude.com in "How Warp builds self-improving agents on Claude," published August 26, 2026 as part of a series on startups transforming their industries with AI. The article describes how Warp turned stateless user feedback into a self-improvement loop for its agents, using a framework based on Agent Skills. Skills are file-based encodings of knowledge that keep instructions out of the raw prompt.

**Company.** Zach Lloyd, the CEO, founded Warp in 2020. Its stack includes Rust, Golang, GitHub Actions, the Claude Platform and Oz, an internal agent orchestration platform.

**Figures reported in the August 26, 2026 article.**

| Measure | Figure |
|---|---|
| Funding raised | $73M |
| Monthly developers building on Warp | 800K |
| Fortune 500 companies using Warp | 56% |
| Claude Code sessions run inside Warp to date | 10M |
| Claude Code sessions per week | 400K+ |
| Total Warp Agent conversations | 40M |

**Where the loop runs.** The pattern covers Warp's entire open-source repository. Spec-writing, review and triage are handled by separate agents, and each one carries a self-improvement loop of its own. Lloyd described the volume of activity in these words: "We have hundreds of people contributing and we're doing thousands of code reviews."